Helen, a hobbyist who writes Lua add-ons for her text editor, has just installed a Lua plugin in Claude Code. She is now looking for a switch or a command to turn it on, and she worries that she skipped a step because nothing asked her to start anything.

The plugin she installed is Lua LSP, which integrates the Lua Language Server with Claude Code, and it does not wait for her to launch the server. Its marketplace listing states: "Once installed, the language server activates automatically when working with .lua files." The two conditions are that the plugin is installed and that the work involves files with the .lua extension. Helen has met the first, so she can begin working on one of her .lua files in Claude Code and the Lua Language Server will activate.